Designers of a historical war game draft battle scenarios with Claude over long sessions. Now and then a backup model takes over one reply, and the designers would prefer to finish that session with the same backup.

Their tool combines server-side `fallbacks` on the Claude API with message threads, a Messages API beta (header `message-threads-2026-08-12` on every request) in which the server holds the conversation between requests. A thread keeps one model and doesn't store a fallback's response, so changing models means opening another thread:

1. Find the `fallback_message` entry in the response's `usage.iterations` and read the model from it.
2. Build a request with `"thread": {"type": "create"}` and the full conversation from your own copy, with `system` and `tools`.
3. Set `model` to the model you read.
4. Leave `fallbacks` out, and keep it out of that thread's later requests, because adding it returns a 400 `thread_fingerprint_mismatch`.